# Design note: an "integrations" group for a Compliance API settings changelog

A changelog built on the Compliance API endpoint `GET /v1/compliance/activities` receives organization setting changes inside `ClaudeOrganizationSettingsUpdated` activities, where each item in `updates` names its setting in `type`. This note proposes one display group for settings that link Claude to plugins, connectors, servers, services and meetings, and explains why each type keeps its own row.

**Plugins take two rows.** `plugin_listed_web_requests_enabled` corresponds to "Allow plugin-listed web requests", which permits plugins to make the web requests they list. `member_chat_api_keys_enabled` concerns members: it lets them save their own API keys for the sites that plugins use in their chats.

**Connectors and visual content stay apart.** `artifact_connectors_enabled` reports whether artifacts may use connectors. `third_party_interactive_content_enabled` reports whether Claude may show maps, images and other visual content that comes from third-party services.

**Claude Code contributes one row.** `claude_code_mcp_events_enabled` belongs in the group because its setting lets members have Claude Code watch MCP servers for events and act on them. The similarly prefixed `claude_code_desktop_mobile_simulators_enabled` goes elsewhere, since it governs the use of mobile simulators in Claude Code Desktop by members and by Claude on their behalf.

**Meetings take two rows.** `claude_meetings_enabled` covers whether members can add Claude to their meetings. `claude_meetings_external_guests_enabled` covers whether Claude can join a meeting that includes people from outside the organization.

```python
INTEGRATIONS = {
    "plugin_listed_web_requests_enabled",
    "member_chat_api_keys_enabled",
    "artifact_connectors_enabled",
    "third_party_interactive_content_enabled",
    "claude_code_mcp_events_enabled",
    "claude_meetings_enabled",
    "claude_meetings_external_guests_enabled",
}
```